Admin API keys and Compliance Access Keys both play a part in a sandbox for every Compliance API endpoint. The Admin API key exercises the Activity Feed, and the Compliance Access Key exercises the chat, file, project, and session endpoints. The setup that supports both is a Claude Enterprise sandbox organization linked to a Claude Console organization under the same parent. Enablement for test organizations follows the same process as for production organizations.